The Metabase listing in the Claude Marketplace, which is for querying and exploring Metabase data, provides 11 tools. They are listed in this order:

- `search`
- `get_table`
- `get_table_field_values`
- `get_metric`
- `get_metric_field_values`
- `construct_query`
- `execute_query`
- `query`
- `visualize_query`
- `create_question`
- `create_dashboard`

Four of the names begin with `get_`, and two begin with `create_`.